**Blocking work and cancelled calls in tools for a self-hosted managed agent (Python)**

Two hazards matter when writing tools for the Anthropic Python SDK's beta self-hosted environment runner. The first is cancellation: an interrupt, or hitting the limit of 325 s, can end a call, so cleanup steps that an async tool awaits need shielding. The second is blocking code inside an async tool, which must be avoided. Move that code off with `anyio.to_thread.run_sync`, or write the tool as a synchronous function decorated with `@beta_tool` and reach any async code from it through `anyio.from_thread.run`.